Any one of several circumstances prevents agent sessions once a workspace has Anthropic Human Review (Anthropic's own review of automated safety findings) turned off. Reaching Claude Platform through a cloud provider is one. Having a user profile attached to the workspace is another. Sessions are also ruled out when the workspace lacks Enterprise Frontier Safeguards, or uses it as an offering to the organization's customers and not for the organization's own use. Only a workspace clear of all these gets its sessions run by the Claude Managed Agents service.